`bot_installed` and `app_deauthorized` are the Zoom Chatbot API webhook events that mark a bot's arrival and departure. According to the Team Chat skill in the partner-built Zoom plugin for Claude, `bot_installed` is triggered when the bot is added to an account and serves to initialize bot state. `app_deauthorized` is triggered when the bot is removed and serves for cleanup.